A developer on a six-person team likes terse explanations and has his own habits for commit messages. He added these to the project's `CLAUDE.md`, the instructions file that Claude Code loads into every session, and committed it. Now his teammates are asking why Claude follows his tastes in their sessions.

Personal preferences have their own home in Claude Code: `CLAUDE.local.md`. He moves his lines out of `CLAUDE.md` and into that file. Then he adds the new file to `.gitignore` himself, so that it stays out of the repo:

```text
CLAUDE.local.md
```

One side effect matters in repos that rely on an `AGENTS.md`. Claude reads that file only until a `CLAUDE.md` or `CLAUDE.local.md` is added, so having Claude read both requires importing `AGENTS.md` into the added file.